A container that authenticates to the Claude API through Workload Identity Federation may face a rule that requires a workspace ID. If it uses the Anthropic CLI (`ant`) and no profile, exporting `ANTHROPIC_WORKSPACE_ID` leaves the exchange without that ID, because `ant` does not forward the variable in that case. The working arrangement has two parts: a federation profile whose config contains `workspace_id`, and `ANTHROPIC_PROFILE` holding the name of that profile.

```sh
ANTHROPIC_PROFILE=<name> ant models list
```